**Runbook: responding to a new Access Transparency entry**

Use this runbook when the Compliance API Activity Feed returns an `anthropic_access` or `cmek_preserve` activity. These entries come from Access Transparency, which eligible Claude Platform customers use to see when Anthropic personnel view their covered content or when Anthropic preserves it.

**Step 1: read `reason_code`.** It holds one of four values.

- `safety_review`: the content was viewed during a usage-policy or safety investigation.
- `incident_response`: the content was viewed while Anthropic investigated an incident affecting your own organization. If you have an open incident ticket, link the entry to it.
- `policy_violation_investigation`: the content was preserved in the course of a Trust and Safety policy-violation investigation.
- `csae_report`: the content was preserved as evidence for a child safety (CSAE) report.

**Step 2: handle an unfamiliar value.** The list is closed, and Anthropic has committed to updating its Access Transparency page if it ever adds a code. Check that page before treating a fifth value as a parsing bug.

**Step 3: if the type is `cmek_preserve`, note the retention change.** Anthropic is keeping this content past the standard retention window. That is rare. One example is a safety review that confirms severely harmful content which an ongoing investigation still needs. Every such preservation is logged for you to see, and this entry is that log record.

**Step 4: if your organization uses a customer-managed encryption key (CMEK), update your key inventory.** The preserved item is no longer under your key. Anthropic re-encrypts it outside the key so that the investigation can continue independently of it. The move applies to the preserved content only, and everything else Anthropic retains for you stays under your key. The `resource_details.id` field, when not null, identifies the item that moved.